**Choosing the environment for a first training**

A training coordinator had to pick one setup for a company workshop and worried about locking people into the wrong tool. PwC faced the same choice, as partner Ussama Baggili recounted in Anthropic's customer Q&A. The initial thought was that the Claude chat version would be best for PwC's internal training. The organizers changed course and ran it in the Claude Code CLI, the command-line interface, inside the VS Code editor. Baggili gave two reasons. Working there would start building muscle memory for more technical usage. PwC also believed in choice and did not want to assume it knew best how the Claude products would be used, so after the session trainees could decide which product they preferred for regular use.